**Q: We manage Claude Desktop in Intune and need a setting that's only in the newer ADMX. Can I upload the new files over the old import?**

Intune requires removing the old import first. Follow this order:

1. Note the values and assignments in the profiles that use the earlier import.
2. Delete those profiles.
3. Delete the earlier import.
4. Import the new files.
5. Create the profiles again.

This matches Microsoft's "Replace existing ADMX files" procedure. Expect a gap: until the new profiles reach a device, Intune doesn't enforce your Claude settings on it. If you don't need a setting that only the new template lists, profiles built on the earlier Claude template keep working as they are.